An online store keeps a long list of supplier product pages and wants a fresh summary of each, produced in one bulk job. The developer runs a separate scraper to download every page first, assuming that bulk submissions can't read the web or would charge extra for it.

The web fetch tool, which lets Claude retrieve full content from webpages and PDF documents, can be included in Message Batches API requests. Web fetch calls made there are priced the same as those in regular Messages API requests. The tool itself has no additional charge beyond standard token costs.

Include the tool definition in the batched requests, for example the basic version:

```json
{"type": "web_fetch_20250910", "name": "web_fetch"}
```

Put each supplier's URL in the user message of its request. Web fetch only retrieves URLs that have appeared in the conversation context, and a URL found only in the system prompt doesn't count.